**Q: If the plaintiff skipped the administrative process, the exhaustion defense is made out automatically. Isn't that what the claim-chart skill in claude-for-legal says?**

No, skipping the process is only one of three elements. The element templates of the claim-chart skill, in Anthropic's claude-for-legal repository, set this baseline for the defense of failure to exhaust administrative remedies:

1. A statute or regulation requires administrative exhaustion.
2. The plaintiff did not complete the required administrative process.
3. No recognized exception applies, such as futility or irreparable harm.

An unfinished process therefore does not establish the defense under this baseline if no statute or regulation required exhaustion, or if a recognized exception fits. The list remains a baseline, subject to the controlling pattern instruction or statute.